`claims.oid` in an Anthropic federation rule ties Workload Identity Federation for the Claude API to a single Azure workload. Set it to the managed identity's full object ID as an exact value. A `subject_prefix` containing that same full object ID is equivalent, and the wizard in the Claude Console fills in both. In this excerpt, the placeholder stands for the complete Microsoft Entra object ID:

```json
"match": {
  "audience": "<APP_ID>",
  "claims": {
    "oid": "<FULL_OBJECT_ID>",
    "tid": "<TENANT_ID>"
  }
}
```